An organization on a Team or Enterprise plan may want to allow, or stop, members asking Claude questions and using the lesson diagram and quiz tools while they study on Claude Academy, Anthropic's learning site. The person to make that change is the Primary owner or one of the Owners. They open Admin settings > Claude Academy and change the setting called "Claude in Academy". It can be changed at any time, so an earlier choice can be reversed later.